`react` and `edit_message` are two tools of the Claude Code Discord plugin that act on existing messages. With `react`, the assistant adds an emoji reaction to any message by ID; Unicode emoji work directly, while custom emoji need the `<:name:id>` form. The scope of `edit_message` is narrower, as it works only on messages the bot itself previously sent. It is useful for progress updates that go from "working…" to the result.